A museum curator is writing wall text for an exhibit on how people have told computers what to do, and he needs to decide where talking to an AI belongs on the timeline. Anthropic's 2026 Agentic Coding Trends Report places it at the end of a long sequence. The report traces the path from machine code to assembly to C to modern high-level languages, and it calls each of these an abstraction layer. Every layer, it says, reduced the gap between human thought and machine execution.

Human/machine conversation is, in the report's account, the most recent step in this evolution. On scale, Anthropic writes that the way people interact with computers is undergoing one of its most significant changes since the graphical user interface. The curator can therefore put conversation after high-level languages and attribute that comparison to the report.